**Writing skill instructions for fragile operations**

A fragile operation, a result that has to be consistent, or a sequence that must be followed as written leaves little room for an agent's variation. For a database migration, a skill in the Agent Skills format can open with "Run exactly this sequence:", give the command below, and close with "Do not modify the command or add additional flags." This style is called being prescriptive, in contrast to giving the agent freedom on tasks that tolerate variation.

```bash
python scripts/migrate.py --verify --backup
```